`runner.generate_tool_call_response()` gives Python code a way to inspect or compute the tool result for the current turn of the Claude SDK tool runner (beta). Its TypeScript counterpart is `generateToolResponse()`. The method executes the turn's tool calls, and it does so even when the turn stopped with `schema_enforcement_failed`, the stop reason that models later than Claude 5.5 can give when output doesn't match your schema. Guard it with a check for `tool_use`:

```python
for message in runner:
    if message.stop_reason != "tool_use":
        continue
    tool_response = runner.generate_tool_call_response()
```